**Q: New Claude Tag admin here. People keep forwarding me errors about sessions not starting in Slack. Did Claude break halfway through their tasks, and do I need to reconfigure something every time?**

Neither is necessarily true. Session start errors in Claude Tag appear before any work begins, so they don't come from a task that failed midway. Some of them are transient and clear on retry; "the session container never connected" is one, and mentioning Claude again in the thread handles it. The rest point to capacity, as with "Still waiting for available capacity", or to environment configuration, such as a pinned environment that isn't set up or a setup script that exits with an error. Read the exact wording to tell which kind you have.